**`BetaAsyncAbstractComputerToolset20260801` and its browser counterpart**

`BetaAsyncAbstractComputerToolset20260801` is the Claude Python SDK's async class for the computer toolset, through which Claude sees desktop screenshots and uses the mouse and keyboard. `BetaAsyncAbstractBrowserToolset20260801` plays the same role for the browser toolset, through which Claude navigates, reads, and interacts with webpages. The two identifiers differ only in the word `Computer` or `Browser`, and both toolsets are in beta.